**How do I choose which config files a Claude Agent SDK agent picks up? And can I turn them all off?**

Use the setting sources option: `setting_sources` in Python, `settingSources` in TypeScript. It decides which filesystem-based settings the Claude Agent SDK loads. An explicit list opts in to exactly the sources you name, from `"user"`, `"project"` and `"local"`. An empty list disables user, project, and local settings.

```python
from claude_agent_sdk import ClaudeAgentOptions

project_only = ClaudeAgentOptions(setting_sources=["project"])
no_settings = ClaudeAgentOptions(setting_sources=[])
```

The empty list doesn't turn off everything, though. Some inputs are read whatever value you pass, among them managed policy settings and the global `~/.claude.json` config.